**Older Claude Desktop versions after the built-in safety check ends**

Once the built-in safety check for Auto mode has ended, an older install of Claude Desktop on third-party (3P) with an LLM gateway may go on trying to use it. Version 19.9903.1 or later of Claude Desktop is needed. Users waiting for that update should stay in **Manual** mode and keep Claude away from browser and preview pane work. The message that signals this situation mentions Claude Code rather than Claude Desktop: `Auto mode needs a newer version of Claude Code`.